Running Claude everywhere required people with systems backgrounds, and the Claude Code team lacked them when Fiona Fung joined. The need arose in building Claude Code on the Web. Raw throughput mattered less to her, because she said the models handle it, and the more important question was where human expertise is still needed. At Code w/ Claude SF 2026 she named the two profiles she weighted most on the Claude Code engineering team: engineers with deep systems expertise and creative builders with product sense.